A jukebox app for a bowling alley offers `claude-opus-5-6` three songs and queues whichever letter comes back. Its system prompt demands the letter alone, and the developer passes the reply to the player unchecked.

That trust is misplaced. A prefill, an `assistant` message placed last in `messages`, fixes how a response starts, but `claude-opus-5-6` doesn't accept one. A system prompt instruction in the Claude Messages API carries no such guarantee, so the application validates the reply. It finds the block whose `type` is `text`, trims whitespace, and confirms that the value is `A`, `B`, or `C`.

With `message` as the response from the Python SDK's `messages.create` call:

```python
answer = next(
    (block.text.strip() for block in message.content if block.type == "text"), None
)
if answer not in ("A", "B", "C"):
    raise ValueError(f"Unexpected answer: {answer}")
```

The `None` default makes a response without a `text` block fail the check as well.